**Worked example: a weekly report in the unified Claude app**

When Anthropic merged Claude Cowork and chat in September 2026, it illustrated the result with a scenario about a weekly report due at noon.

1. **The request.** Before heading out, the user asks Claude what moved in the pipeline last week and adds: "Write it the way we always do, flag anything that slipped, and put the highlights in five slides for the leadership meeting."
2. **Check-ins.** Claude asks if something is unclear. By default it also asks before taking an action. A user who prefers fewer interruptions can turn on an option that lets Claude keep working and check in only when something needs a closer look. The final say stays with the user.
3. **Progress.** On the way to the office, the user checks the task from a phone.
4. **Results.** At the desk, the report is waiting as a doc and the slides are ready to open. One conversation produced both, so the slides already match the report.
5. **Revision.** The user fixes a line by hand and leaves Claude a comment on a slide. Claude Docs (documents written together with Claude) and Claude Slides (presentations that Claude drafts) allow direct editing, presenting from Claude, and download as PowerPoint or PDF.
6. **Sharing.** Work made with Docs, Slides, or Claude Design sits at one shareable link that opens on a phone, where an element can be selected and moved or Claude can be told what to change.
7. **Repetition.** Once the task is scheduled for every Monday, Claude starts the report without being asked.